**What the plugin server lists match**

`allowedPluginMcpServers` and `deniedPluginMcpServers`, the lists that limit plugin-provided remote MCP servers in Claude Desktop on 3P (third-party), compare entries against the server's own `url` only. They don't check the hosts that receive OAuth sign-in, registration, and token requests. Those requests can be pointed at other hosts by either the server's OAuth metadata or the plugin's `.mcp.json` file, which is where the plugin declares the server.